Claude Mythos models are missing from one availability list on Claude Platform on AWS, while three Fable versions (Claude Fable 5, 5.1 and 5.2), three Opus versions (Claude Opus 5, 5.5 and 5.6) and two Sonnet versions (Claude Sonnet 5.5 and 5.6) are on it. Those eight models can use a refusal's token to pay less for a retry on another model through the Messages API. The list is for fallback credit, which is in beta on this platform.